**Q: Where's the session timeout option in the Claude Console? I'm an Admin and can't find it.**

It is in the Policies section of the Security page, under the name Shortened session length. It sets a maximum session length, after which users have to sign in again even if they have been active. To turn it on:

1. Log in to your Console account as an Admin.
2. Open the Security page.
3. Find the Policies section.
4. Click "Enable" next to Shortened session length and choose 1 day, 3 days, or 7 days from the dropdown.
5. Click "Enable" to confirm your selection.

Sessions already older than the chosen duration expire right away.